**Three values that turn on web search for Claude**

To let Claude search the internet, a Python developer builds a dictionary with three entries: the tool type string `web_search_20250305`, the tool name `web_search`, and a limit on searches, such as 5.

```python
web_search_schema = {
    "type": "web_search_20250305",
    "name": "web_search",
    "max_uses": 5
}
```

These entries are the fields `type`, `name` and `max_uses`, which the Claude Academy course "Claude with Google Cloud's Vertex AI" presents as required. Together they form the schema for Claude's built-in web search tool.